Ingrid installs office phone systems. She knows that very small firms rarely work out for her, and she is protective of her tidy CRM. She wants a say before any list is built or imported.

The list-building step of the grow-pipeline skill in Anthropic's Small Business plugin gives her three decision points. She gets one correction pass on the ideal customer profile before the list is built; the skill says a remark like "yes, but not the ones under 10 employees" is worth more than any enrichment. She then approves the list before any copy is written.

Writing the list into HubSpot needs its own separate yes, with the count of contacts and companies stated. Ingrid can decline without losing anything from this step, because the XLSX file is the deliverable.